**How admins obtain memory data from a Claude organization**

Admins of a Team or Enterprise organization that runs Claude's legacy memory can export all memory, which is retained and exportable under the organization's data retention policies. They receive the memory synthesis (the insights Claude has gathered across chats) along with the chat summaries, each summary still linked to its originating conversation. Both arrive as part of the standard conversation history export.